**/call-prep**

/call-prep is a skill included in the Sales plugin for Claude Cowork. It prepares a user for a sales call with account context, attendee research and a suggested agenda. The skill comes already structured to read the opportunity, the call transcripts and the plan, and to write a sheet that the rep can scan a minute before the call.